Getting Claude's answer as a Rust struct takes two derives and one method in the Anthropic Rust SDK. The struct needs `JsonSchema` (from `schemars`) to supply its schema and `Deserialize` (from serde) to be rebuilt from the JSON. The request builder below does not set `output_config.format`, because the SDK fills that structured outputs field with the transformed schema. The value is read with `response.parsed_output?` after naming the struct in `parse()`.

```rust
#[derive(Debug, Deserialize, JsonSchema)]
struct ContactInfo {
    name: String,
    demo_requested: bool,
}

let question = MessageParam::user("Extract: John Smith wants a demo.");
let params = MessageCreateParams::builder()
    .model(Model::ClaudeOpus5_6)
    .max_tokens(1024)
    .messages([question])
    .build();
let response = client.messages().parse::<ContactInfo>(params).await?;
let contact = response.parsed_output?;
```